**Notebook and Promptfoo evaluation compared: the claude-cookbooks classification guide**

The classification guide in Anthropic's claude-cookbooks repository exercises the same task in two places: the tutorial notebook `guide.ipynb`, and an evaluation in the `evaluation/` folder that runs on Promptfoo and is configured by `promptfooconfig.yaml`. The two share their prompts and data but differ in who calls the model and with which settings.

| | `guide.ipynb` | Promptfoo evaluation |
|---|---|---|
| Prompts | Functions in the notebook | The same 3 prompts, loaded from `prompts.py` |
| API calls | The functions call the Claude API | The functions return the prompt; Promptfoo calls the API and stores results |
| Model settings | Claude Haiku with default sampling settings | A recorded temperature sweep on `claude-haiku-4-5` |
| Data | The classification dataset | The same data, found in `dataset.csv` |

The model row matters when reading results. The notebook left sampling at its defaults, while the checked-in Promptfoo configuration records a temperature sweep, meaning runs at several `temperature` values, on `claude-haiku-4-5`.

Tests in the evaluation live in two files. Conditions that change with each row are defined in `dataset.csv`, and conditions that stay consistent across every test case are defined in `promptfooconfig.yaml`.

The workflow ends back in the notebook. Promptfoo prints the results for each dataset row to the terminal when the evaluation finishes, and `guide.ipynb` is where those results are then analyzed. Promptfoo's web UI and its output file, which supports many formats, are the other ways to get at them.